A tech lead reviews her team's work in the Code tab of Claude Desktop and had several sessions set to show a summarized version of the conversation. After an update, those sessions open looking different, and the option she used to pick is missing from the menu.

This is the result of Claude Desktop v1.46388.1, released 2026-09-04, which removed the Summary transcript view from the session's Transcript view menu. Sessions that had Summary selected open in the Normal view, which explains the change she noticed.

For control over how sessions appear, v1.52386.0 (2026-09-10) added a default transcript view setting. She can choose Normal, Thinking, or Verbose for new sessions from Settings > Claude Code, or make the current view the default from a session's Transcript view menu.